To see how an industry within a geography divides into archetypes, a user can get a competitive map of that market. In the Grasp plugin for Claude, such a map is made when the user asks for it explicitly or picks it as the format for a broad market request. The skill responsible is competitive-mapping.